The message `Cannot use PR/MR #<number>` in Claude Code concerns a case where `pull/` and `merge-requests/` both exist at different commits; do what the message says. It relates to repositories whose `origin` is neither github.com nor gitlab.com, such as GitHub Enterprise or self-managed GitLab. On those hosts a `#` number resolves to whichever path exists, while URLs map by type: `merge-requests/` for merge request URLs and `pull/` for pull request URLs. These rules govern creating a worktree from a change with the `--worktree` flag.